`content-production` is a skill in the Kowalah plugin from the Claude marketplace. It helps run, improve or set up how a team takes content from brief to draft, review, approval, publishing, reuse and measurement. Its description frames the goal from the team leader's side: "How do we get more good content out without it all going through me?"